An IT lead at a civil engineering firm, Tomasz, supports staff who run Claude Desktop through Microsoft Foundry. Several engineers have told him that the app now shows a single place to type, and he wants to know whether this is an experiment or the normal behavior.

It is the normal behavior. Anthropic's Claude changelog announced that unified Claude, which combines chat and Claude Cowork behind one message box, became generally available and on by default. The change covers current versions of Claude Desktop for organizations that use Amazon Bedrock, Google Cloud, or Microsoft Foundry. Tomasz's firm uses one of those three clouds, so the default applies to staff on a current version. If he wants to change it, he can use the Unified Claude switch in the Enterprise Admin Console or the `desktopHome` setting.